**Two ways to lose information**

A backend engineer runs an agent on the Claude API that reads long log files, and she wants to know what disappears when she shrinks its context. She has two candidates, and they lose different things.

Tool-result clearing (the `clear_tool_uses_20250919` context edit) drops old tool results wholesale. The content of a cleared log is gone until the agent fetches it again by repeating the tool call.

Compaction (the `compact_20260112` edit) replaces older conversation with a summary. The substance of the log stays available in compressed form, but verbatim detail is lost.

If her agent needs an exact error line from an earlier file, clearing means it has to read the file again. With compaction the agent usually still knows the main findings from that file, though the exact wording may not have made it into the summary.